The section titled "combinations by configurations" belongs to the report of a measured latency search, in which many changes to a Claude API workload are compared on an eval. A combination is a set of changes switched on together, and a configuration is one mix of model, effort and thinking. Three things are recorded there: what the first pass dropped, the number on which each drop was decided, and what was left out. A pass is an interleaved run of configurations over the same tasks, always including the baseline.